The Compliance API must be enabled for an organization for local sessions, those on users' machines, to be captured, and capture applies while users are signed in with their Claude Enterprise account. For Claude Code, two setups fall outside what the session endpoints return. One is authentication with a Claude Console Developer API key. The other is running through a third-party cloud platform such as Amazon Bedrock, Claude Models on Google Cloud (Google managed), or Microsoft Foundry.